An **MCP server** card appears when you click **MCP server** under **MCP servers** in the Claude Console's Create session dialog box for Claude Managed Agents. The card contains a **Select a server** dropdown menu, and MCP tunnels (a Claude Platform research preview) are placed at the top of its list. The menu is filtered: a tunnel shows up only if it belongs to the currently selected workspace and has an active CA certificate registered.